**Forward proxy rules for a tunnel install**

The forward proxy setup for a Claude Enterprise MCP tunnel precedes the install on any network that has a forward proxy. Two cases skip it: the setup is already done for this install, or the engineer is following **Add a host**, which copies the first host's files. One more rule concerns releases. Images built for a forward proxy on a release other than the one being verified have to be built again on the verified release.